`request_counts` on a Claude API Message Batch object (beta type `BetaMessageBatch`) tallies the batch's requests by status. Its values always add up to the total number of requests in the batch. Every request begins in `processing` and moves to another status only once processing of the entire batch ends. The object has this shape:

```json
"request_counts": {
  "canceled": 10,
  "errored": 30,
  "expired": 10,
  "processing": 100,
  "succeeded": 50
}
```